A subagent fold is easy to discard when it lives on its own throwaway branch, and a branch requires a git repository. Users whose copy of single-agent-loop-kit is already a git checkout have one and move on. Everyone else following the support-desk runbook creates one inside the example folder, recording the untouched files in a commit labelled "Starting point":

```bash
git init && git add -A && git commit -m "Starting point"
```